**Choosing between two sources for one marketplace name**

When a new plugin catalog in Claude Code carries the same name as one you registered from elsewhere, you have to pick a source. Staying with the registered one means installing by its name with `/plugin install <plugin>@<name>`. Moving to the new one means running `/plugin marketplace remove <name>` and repeating the install that used `--marketplace <source>`. Either choice gets you past the error `Marketplace "<name>" is already added from a different source`.